Priya maintains a Claude Code mod, a plugin whose hooks module holds JavaScript functions that Claude Code calls when events happen. One hook had grown long, so she moved part of it into a small helper written inside the hook and handed it `$`, the mods API object. Now `claude plugin validate` fails.

The problem is where the helper lives. Passing `$` to a function defined inside the hook fails validation, and so does passing it to a method. Claude Code does accept `$` passed to a function declared at the top level of the hook's own file, so Priya moves the helper there:

```javascript
function loadNotes($) {
  return $.store.get('notes')
}
```

Her hook calls `loadNotes($)`. A hook can also pass `$` to the `read` and `update` functions that `$.state` uses. Mods need Claude Code v2.1.287 or later.